Claude Code draws a chart in the terminal when a user asks it for one. Anthropic's changelog of November 20, 2026 gives that request as the way to start using the feature. The illustration accompanying the announcement shows a Claude Code terminal in which a prompt asks for a chart and blue bars rank five regions. The drawing is done by easel, a built-in mod.